Leadership at a city administration asks Renaud, their Claude for Government tenant administrator, two questions: which Claude models were used over the past half year, and which people used Claude on each day of last week.

Both answers come from **Group by** on the **Analytics** page of the tenant admin portal (in beta). Its basic choices are **Organization**, **Product**, and **Model**, so for the six-month question Renaud selects **Model** and clicks **Apply**.

The second question needs options that exist only for a range of up to 31 days. Within such a range he can group by **Member**, combine several groupings, and set **Each row covers** to **Per day**. Last week fits easily, so he picks **Member**, chooses **Per day**, and applies. A daily member breakdown over six months is not available as one range.